**`token_endpoint_auth`**

`token_endpoint_auth` is a read-only nested attribute within the refresh token configuration of an MCP OAuth vault credential. Its full path in the `anthropic_beta_vault_credentials` data source of the public beta Anthropic Terraform provider is `items.auth.mcp_oauth.refresh.token_endpoint_auth`. It contains three nested attributes, named `client_secret_basic`, `client_secret_post` and `none`.

```text
items.auth.mcp_oauth.refresh.token_endpoint_auth.client_secret_basic
items.auth.mcp_oauth.refresh.token_endpoint_auth.client_secret_post
items.auth.mcp_oauth.refresh.token_endpoint_auth.none
```